**Briefing: Anthropic's "Meet Claude Duet" webinar**

**Event.** "Meet Claude Duet: Your Proactive Agent for Work" is the title of an Anthropic webinar about Claude Duet, Anthropic's app in which Claude works as a proactive agent.

**Date and format.** The webinar was scheduled for Dec 17, 2026, from 11:00 AM to 12:00 PM PT, as a live session. The team that built Claude Duet was to present it, and the hour was to close with live Q&A.

**Speakers.** Anthropic listed three of its own staff: Karan Ahuja, Head of Product, Claude Duet; Gabe Mulley, Member of Technical Staff; and Nicole Zhang, Product Marketing.

**Agenda.** Planned topics included an explanation of what a proactive agent is and an account of how Claude Duet differs from the Claude app. The presenters were also to walk through using Claude Duet alongside other Claude products.

**Product content.** Attendees were to see the latest capabilities added to Claude Duet since its research preview. Anthropic says that these capabilities are powered by its best models for knowledge work.

**Audience.** Anthropic addressed the session to "anyone with a lot on their plate who wants to make room for their best work" and stated that no technical background was needed.